**How to control the ending of an NDA triage in the commercial-legal plugin**

The nda-review skill in Anthropic's claude-for-legal repository sorts non-disclosure agreements (NDAs) into GREEN, YELLOW and RED. A team can shape what users see when a triage finishes.

**1. Answer the cold-start interview.** The plugin interviews the team on first use. One question reads: "When someone finishes an NDA triage, what do you want them to do with the output? I'll add that as a standing instruction at the end of every review."

**2. Check the stored setting.** The skill tells Claude to read `closing_action` under `## NDA triage preferences` in `~/.claude/plugins/config/claude-for-legal/commercial-legal/CLAUDE.md`. One example configuration is:

```
closing_action: "Submit to [CLM] using the standard NDA workflow.
Legal will confirm before routing for signature."
```

A configured value is appended verbatim at the end of every output. With nothing configured, the appended line is "Route final NDA through your standard approval process."

**3. Know what a connected CLM changes.** If a CLM (contract lifecycle management system) is connected, Claude is told to offer a record in the standard NDA workflow for GREEN, and a record with a note listing the flagged items for YELLOW. A RED result gets no record, because the next move belongs to the lawyer.

**4. Pick from the decision tree.** The skill has Claude end with the next-steps decision tree defined under `## Outputs` in the same CLAUDE.md. Its five default branches are draft the X, escalate, get more facts, watch and wait, and something else. These are a starting point rather than a lock-in, and Claude is told to customize them to what the triage just produced. The lawyer picks the option.